A session outcome can be defined on the hosted Claude Managed Agents service, but a self-hosted Claude Managed Agents server rejects the attempt with a `400` error. The feature isn't available there, as opposed to being off until a server setting is made. Put the description of the task in a `user.message` event, the event that carries a user message to the session.